**Claude API, `GET /v1/organizations/me`: beta or not, and what's the return type?**

It sits in the beta part of the Claude API reference, under the name Get Current Organization, and its return type is a `BetaOrganization` object. That object describes the organization associated with the API key used to authenticate the request.

The request path is simply `/v1/organizations/me`. A successful (200) response in the reference example looks like this:

```json
{
  "id": "12345678-1234-5678-1234-567812345678",
  "name": "Organization Name",
  "type": "organization"
}
```

Two names are easy to mix up here: `BetaOrganization` is the name of the returned object, while the `type` value in the example JSON is `"organization"`.